**Security question: do the helper processes Claude Code launches inherit my API key or mTLS passphrase in their environment?**

Claude Code 2.1.325 removed those secrets from several of them. Programs that the sandbox starts for its own use, such as its network bridge, now run without Claude Code's sign-in tokens and API keys in their environment. Separately, ripgrep, local git commands and the sandbox runtime's own helper programs now run without the passphrase for the mTLS (mutual TLS) client key in their environment. Note that the two lists differ: the first covers tokens and keys, and the second covers the passphrase.